**Using a private key file from a Python MCP client**

A Python service with a key in `private_key.pem` can authenticate to an MCP (Model Context Protocol) server through signed JWT assertions, the recommended client credentials format. The work has two stages. First, describe the assertion: the client ID as issuer and subject, the key, the algorithm `RS256`, and a 300-second lifetime, all given to `SignedJWTParameters`. Second, hand the result of `create_assertion_provider()`, along with self-written token storage, to `PrivateKeyJWTOAuthProvider`.

```python
from pathlib import Path

from mcp.client.auth.extensions.client_credentials import (
    PrivateKeyJWTOAuthProvider,
    SignedJWTParameters,
)
from mcp.shared.auth import OAuthClientInformationFull, OAuthToken


class InMemoryTokenStorage:
    def __init__(self) -> None:
        self.tokens: OAuthToken | None = None
        self.client_info: OAuthClientInformationFull | None = None

    async def get_tokens(self) -> OAuthToken | None:
        return self.tokens

    async def set_tokens(self, tokens: OAuthToken) -> None:
        self.tokens = tokens

    async def get_client_info(self) -> OAuthClientInformationFull | None:
        return self.client_info

    async def set_client_info(self, client_info: OAuthClientInformationFull) -> None:
        self.client_info = client_info


jwt_params = SignedJWTParameters(
    issuer="my-service",
    subject="my-service",
    signing_key=Path("private_key.pem").read_text(),
    signing_algorithm="RS256",
    lifetime_seconds=300,
)

provider = PrivateKeyJWTOAuthProvider(
    server_url="https://mcp.example.com/mcp",
    storage=InMemoryTokenStorage(),
    client_id="my-service",
    assertion_provider=jwt_params.create_assertion_provider(),
    scope="read write",
    issuer="https://auth.example.com",
)
```